**Incident review: Claude answered in a channel after it was removed**

*Scenario.* An administrator at a Claude Enterprise organization wanted Claude out of #release-chatter. Working with the Claude Tag API, which is in beta, she found the channel's `slch_` ID, set `enabled` to `false`, and removed the channel. The next day a colleague mentioned Claude there and received an answer.

*What was done correctly.* Turning Claude off first was the expected order, because the API usually refuses to remove a channel where Claude is on. The exception is a restricted compliance configuration such as zero data retention, where the setting can't be changed and removal succeeds with Claude on.

*Cause.* Removal deleted the channel's settings, including the `false` value. A removed channel inherits whether Claude is on, here from its Slack workspace, where Claude was on. The mention set the channel up again under a new ID, without its own settings or the deleted memory. Had the inherited value been off, Claude would have stayed off.

*The missed check.* Before removing a channel where Claude must stay off, call List Slack Workspaces with `include_inherited` set to `true` (`includeInherited` in Java and PHP, `IncludeInherited` in C# and Go). If the workspace's `enabled` setting (`Enabled` in C# and Go) is `true`, keep the channel. Channels shared across an Enterprise Grid need more than this check: keep them and limit Claude in them.

*The better operation.* The goal was to keep Claude out, which calls for turning Claude off in the channel's settings and stopping there. Removal is for retired channels or for sessions and memory that are no longer needed. A channel reset covers a third case: clearing settings while preserving sessions and memory.